An engineer working on an inventory agent for a bike shop wants outbound traffic closed off with three exceptions: installing libraries, reaching the tool servers the agent is configured with, and calling the shop's stock API. She wants to know how to write that down.

In Claude Managed Agents, this belongs in the `networking` block of the environment, the template that cloud containers are created from. A `limited` block denies traffic by default and takes three opt-in fields:

```json
{
  "networking": {
    "type": "limited",
    "allow_package_managers": true,
    "allow_mcp_servers": true,
    "allowed_hosts": ["api.example.com"]
  }
}
```

`allow_package_managers` permits registries such as PyPI and npm, `allow_mcp_servers` permits the agent's configured MCP server endpoints, and `allowed_hosts` lists individual hosts. All three are optional, so she includes only those the agent needs. The two boolean fields default to `false` when omitted.